**Inspecting a run's sandbox and running scaffold scripts in plugin evals**

When a Claude Code plugin eval gives an unexpected result, looking at what Claude produced helps. `claude plugin eval` (Claude Code v2.1.269 or later) can preserve each run's sandbox directory and show where it is; ask for this with `--keep-temp`, since it is not the default. A related surprise is a case whose `scaffold_script` didn't execute. Those scripts are also opt-in, and the flag that runs them is `--scaffold`.